A parts-catalog search assistant for bike shops runs on Claude Platform on AWS, and a sister product uses Claude Models on Google Cloud (Anthropic managed). Their shared engineer assumes that each cloud needs its own runbook for when records of Anthropic staff access begin.

One set of rules covers both. Access Transparency is a Compliance API record of access to your data by Anthropic personnel, for what it covers. For companies offering Enterprise Frontier Safeguards (EFS) to customers, its workspace-level rules apply on Claude Platform, Claude Platform on AWS, and Claude Models on Google Cloud (Anthropic managed). Under them, it turns on permanently, one workspace at a time, in the organization carrying customers' traffic, and recording can start up to 2 hours later.

Where these rules differ from the general Access Transparency rules or the EFS guide's Access Transparency check, the workspace-level rules replace them.